**`suppress_notification` on the deny endpoint**

`suppress_notification` is the only request body field of the Claude Enterprise Admin API endpoint that denies spend limit increase requests, `POST /v1/organizations/spend_limit_increase_requests/{spend_limit_increase_request_id}/deny`. It is an optional boolean with a default of `false`. When it is `true`, Anthropic doesn't email the member to say that their request for a higher spend limit was denied. The API is in public beta and is available to Enterprise organizations with usage credits enabled.